**What does the Claude Console ask for when I connect an S3 bucket for Enterprise Frontier Safeguards? I'd like to use a bucket we already have.**

An existing bucket's name won't do. Customer-owned storage, part of the Enterprise Frontier Safeguards (EFS) beta, keeps a workspace's Sealed Safety Data in a bucket in your own cloud account, and the setup expects a new bucket.

In the Claude Console's **Connect storage** dialog, pick **Amazon S3** as the provider and click **Continue**. The next step takes three values: the ID of the AWS account where you'll create the bucket, the AWS region for it, and the name you plan to give it, entered under **New bucket name**. Choose a name that none of the buckets you already own uses.